**Prefix check: list of disqualifying edits**

The prefix check compares what precedes a resent thinking block with what was there when Claude produced it, on models with preserved thinking such as Claude Haiku 5.5. These edits count as a change:

* Rewording a tool description, even by one word.
* Changing, inserting, moving, or deleting an earlier message, whatever its role.
* Changing text that comes before a thinking block within the same message.

A change invalidates only thinking that already follows it. Earlier thinking and thinking produced afterward stay valid.